Two siblings both pay for Claude Pro. Marco's message box is a single field, while Elena's still offers two options, and she has spent ten minutes hunting through menus for a switch.

There is no switch to find. The new Claude experience, which merges chat with Claude Cowork, rolls out in stages, so even accounts on the same plan receive it at different times, and users don't need to enable anything. On Pro, Max, or Ultra, the message box is the sign to read: if it still shows "Chat" and "Cowork" options, the account doesn't have the new experience yet. Elena can keep using chat and Cowork as she does today until her account moves over.

The change is one-way on Pro, Max, and Ultra plans. Marco can't return to separate "Chat" and "Cowork" options, and Elena won't be able to once it reaches her.